Jamal, a platform engineer, has a hook in Claude Code that feeds Claude a note about the current sprint's deployment targets. In long sessions the details blur after the conversation is condensed, and he ends up pasting the note again by hand.

Compaction is the step in which Claude Code summarizes the conversation history to fit the context window. Context that hooks added earlier gets no special protection there, and it is summarized with the rest of the conversation.

The feature that fits is a SessionStart hook that matches the `compact` source. Claude Code runs such hooks at compaction and adds their output to the compacted context. Jamal sets up a SessionStart hook that outputs the deployment note and matches `compact`, so the note is added again after compaction without any pasting.